**First chat message after every deploy is sluggish, then things speed up. Any trick?**

That pattern fits a cold prompt cache, where the first real request has to write the entry. The Claude API lets you pre-warm the cache, meaning you write it before real traffic arrives. Send a request with `max_tokens: 0` at startup, or on an interval. The API runs prefill, which is the pass that reads the prompt, and writes the cache at your `cache_control` breakpoint. The first real request then avoids the cache-miss latency.

You pay the normal cache-write charge for that call. Put the breakpoint on the last block shared with real requests, such as the system prompt, and send the same thinking and effort settings that your real traffic uses.